**Q: I'm tuning the wording of my appended system prompt and want to keep testing in the same Claude Code conversation. Can I make each tweak apply without starting over?**

Yes: pass `--system-prompt-snapshot off`. Claude Code normally builds the system prompt on a conversation's first request, records it, and reuses it until the conversation is compacted, so edited flag text on a `--continue` run has to wait. With the snapshot set to `off`, Claude Code rebuilds the prompt for every request instead of using the recorded copy.

```bash
claude --continue --append-system-prompt "Draft rules" --system-prompt-snapshot off
```

Edit the text, run the command again, and the prompt is built from your new wording. The flag needs Claude Code v2.1.257 or later, works in interactive and non-interactive modes, and defaults to `on`, which reuses a recorded prompt wherever recording applies.